Thirteen tools come with one Claude marketplace plugin for go-to-market teams, and their names fall into five groups. Four refer to agent memory: `get_agent_memory`, `get_agent_memory_sections`, `get_bulk_agent_memory` and `search_agent_memory`. Three refer to agent decisions: `get_agent_decisions`, `get_agent_decisions_sections` and `get_bulk_agent_decisions`. Smart fields appear in `generate_smart_fields` and `get_smart_field_schemas`, workflows in `list_workflows` and `get_workflow_instructions`, and accounts in `lookup_accounts` and `get_recent_account_activity`. The plugin that provides this set is Actively.